Cloud sandboxes and self-hosted sandboxes are the two places where a Claude Managed Agents session can run its tool calls. The cloud kind is an isolated Linux container on infrastructure that Anthropic manages, and the session's tools and code execute inside it. The self-hosted kind sits on your own infrastructure and executes the agent's tool calls there. Picking a self-hosted sandbox relocates the tool calls and nothing more: Claude continues to run on Anthropic's side.